**A needed model still gets no provider review**

Suppose users of Claude Desktop on 3P depend on a model for which the provider still doesn't review Claude's actions when February 16, 2027 arrives. Claude Code's built-in safety check ends that day, so an Auto mode action that needs a review and lacks one waits for a user's approval or doesn't run. The administrator's response in this case is to turn off **Allow Auto mode**, whose key is `autoModeEnabled`.